**`details.content.response` is `null` on one flagged message. Am I reading the wrong field?**

The field is right. In the beta Safety Cases API, `details.content` holds the stored `request` and `response`, and `response` is `null` when no response was stored. A `compliance_review_item`, the object returned for a flagged message, has a `details` block with five fields, shown here in shortened form:

```json
{
  "type": "message",
  "message_id": "msg_01XFDUDYJgAACzvnptvVoYEL",
  "model": "claude-opus-5-6",
  "content": {
    "type": "create_message",
    "request": {
      "model": "claude-opus-5-6",
      "max_tokens": 1024,
      "messages": [{ "role": "user", "content": "Hello, Claude" }]
    },
    "response": null
  },
  "content_unavailable_reason": null
}
```

Have your code check `response` before it looks inside, and take the prompt from `request`.